**We're rolling out an AI tool and I assumed a few enthusiastic champions per team is the best way to spread it. Is that what IG Group found with Claude?**

IG Group found that managers mattered more. When it analyzed how Claude was being adopted, team-wide adoption rates were significantly higher in teams whose managers actively used Claude than in teams that depended solely on individual champions. Olga Pirog, who leads IG Group's Data and AI transformation team, reported this pattern in Anthropic's case study. IG Group responded by training and engaging managers first, and the case study says that this sped up adoption across departments.